No spans at all from the Anthropic SDK is a symptom with three things to verify. Start with ordering: your application has to register its OpenTelemetry tracer provider ahead of the first SDK call. Next, confirm that the latest SDK version is installed, which in TypeScript means `npm install @anthropic-ai/sdk@latest`. Last, look through the process environment for a setting that disables tracing, and make sure `false` isn't the value of `ANTHROPIC_OPEN_TELEMETRY`.